**Q: I just started with Claude Code and keep seeing "skills" mentioned. What is one, and do I have to turn it on each time?**

A skill in Claude Code is a file named `SKILL.md` that contains instructions. Once you create the file, Claude adds it to its toolkit, which extends what Claude can do.

A skill gets used in one of two ways. Claude can use it on its own when the skill is relevant to the work, so you don't have to call it every time. You can also invoke it directly by typing a slash followed by its name, in the form `/skill-name`. A skill named `deploy`, for instance, runs when you type `/deploy`.